**Our Android project started as a Zoom Virtual Agent WebView embed, but now I have questions that aren't Android-specific, and there's some Contact Center mobile work too. Does the Zoom Claude plugin point anywhere else for those?**

Yes. The `virtual-agent/android` skill in the partner-built Zoom plugin, in Anthropic's knowledge-work-plugins repository, has a Chaining list that names two other skills to continue with.

For product-level patterns, it points to its parent virtual-agent skill, one directory up at `../SKILL.md`. For Contact Center mobile scope, it points to the `contact-center/android` skill at `../../contact-center/android/SKILL.md`. Both paths are relative to the Android skill's own folder, `skills/virtual-agent/android/`. Your general Virtual Agent questions match the first link, and the Contact Center mobile work matches the second.